**When an unused extra breaks `uv sync`**

An install of tau2-bench with `uv sync` can fail over a dependency that the user never intended to install. One broken package in any part of `pyproject.toml` is enough, and `TAU_BENCH_SETUP.md` in Anthropic's "Picking the Right Model" workshop names plain `pip install -e .` as the recommended, far more forgiving fallback. The guide attributes the failure to how `uv` resolves dependencies: it covers every optional extra and the whole `requires-python` range in what is called a universal lock.